**Q: What is `join-keys.md` in the Claude for Manufacturing plugin, and when does it get used?**

It is a reference file of the plugin's `data-consolidate` skill, in the anthropics/claude-plugins-official repository at `plugins/claude-for-manufacturing/skills/data-consolidate/reference/join-keys.md`. Its opening instruction to Claude is "Load this before joining anything."

The file starts from the premise that a plant does not have one database. It has five to eight systems, bought at different times by different departments, and the same physical thing carries a different identifier in each one. The file therefore lays out which identifiers link those systems (the join keys) and how to normalize them so that matching records can be found. The plugin is a reference implementation and is not actively maintained.